Halting a quote because a field is empty would be a guess, and it would block the very question to the customer that could fill the gap. So a violation that hinges on missing information is only weighed in the score, as are milder concerns like a date that looks hard to meet, an awkward material or a tolerance that is tight yet achievable. Under the rules of the Claude for Manufacturing `customer-inquiry-intake` skill, a hard disqualifier that ends the automated sequence must be determinable from facts actually stated.